**Image understanding model: what the term excludes**

"Image understanding model" describes Claude's relationship to pictures: it interprets and analyzes them and does nothing further. Generating, producing, editing, manipulating, and creating images are all outside its abilities. This holds for Claude Opus 5.6 and every other Claude model with vision. On the Claude API, an `image` content block is a way to give Claude something to examine, such as a chart to interpret or two pictures to compare.